**`ComponentTemplate` and the two exports of a component file**

`ComponentTemplate` is the TypeScript type of the `config` object that every component file exports in the UI state and components design of the claude-agent-sdk-demos email agent. The object carries `id`, `name`, `description` and `stateId`. The `stateId` field names the UI state, meaning the persistent structured data, that the component uses. Alongside `config`, the file exports a React component named `Component`.

```typescript
export const config: ComponentTemplate = {
  id: "spending_chart",
  name: "Spending Chart",
  description: "Visualizes expenses over time by category",
  stateId: "financial_dashboard" // Which UI state this component uses
};
```